**We have months of chat history recorded with thinking turned off. To continue those chats with adaptive thinking on the Claude API, must we insert placeholder thinking blocks?**

No placeholders are needed. With adaptive thinking, an assistant message that contains no thinking block is valid. That covers history produced by a model that didn't think, and history produced under a setting where thinking was off. Send those assistant messages as they were stored.

Inventing blocks wouldn't help anyway, since the API uses a block's `signature` to verify that Claude wrote it. New responses can also come back without any thinking block, and under adaptive thinking those are valid history as well.